**What is Meta Ads Skills - Automations.app, and who makes it?**

Meta Ads Skills - Automations.app is a plugin listed in the Claude marketplace, and its maker is Automations.app. The plugin bundles twelve AI agent skills, all aimed at cross-platform Meta advertising, which takes in placements on both Facebook and Instagram. Each skill handles one job and has its own name, such as meta-ads-campaign-planning for planning a campaign or meta-ads-ab-test-design for designing an experiment. The marketplace listing for the plugin carries an "Add to Claude" button.